Grace teaches an evening programming class and is building a practice helper on the Claude API. She wants one instruction to produce both working code and tests, without a separate prompt for every step.

Claude's text editor tool allows several file operations in service of one request. The Claude Academy course "Building with the Claude API" demonstrates this with: "Open the ./main.py file and write out a function to calculate pi to the 5th digit. Then create a ./test.py file to test your implementation." Claude first views the existing main.py. It then replaces the file's contents with a new implementation containing the pi function, and finally creates test.py with unit tests. Three operations are involved: view, replace and create. Grace's helper needs an implementation for each, since the tool's schema is built in but the code that changes files is not.